**Q: Dynamic workflows for Managed Agents: GA or beta? Which header?**

Beta. Anthropic released dynamic workflows for Claude Managed Agents on October 9, 2026, in beta on the Claude Platform, and the listed account type is API. The header for the beta is:

```
managed-agents-2026-04-01
```

Dynamic workflows are the feature that lets an agent take on work with many pieces by writing a program that sends out many agents in phases and merges the results. The date inside the header name, 2026-04-01, differs from the October 9, 2026 release date, so copy the header exactly as written.